# Briefing: Where to Look for Paths, Scopes and Patterns in Zoom Cobrowse SDK Work

**Subject.** This briefing concerns `cobrowse-sdk-api.md`, a reference file in the rest-api skill of the partner-built Zoom plugin, which is published in Anthropic's knowledge-work-plugins GitHub repository. The file divides the work of implementing a Cobrowse SDK API call among three places.

**Methods and paths come from the reference.** The file is an endpoint inventory for the Cobrowse SDK, intended for discovering which endpoints exist. Its method and path entries are generated from the `paths` object of the official Zoom API Hub OpenAPI document, which the file mirrors for this product area.

**Scopes come from the Zoom API Hub.** A scope is a named permission attached to an API call. The reference notes that each operation defines its own scope names and that these names are frequently granular. It advises checking the API Hub operation page for the exact scopes before implementation. Its endpoint table has columns for method, endpoint, summary and operation ID, and none for scopes.

**Orchestration patterns come from the examples.** The reference directs readers to `../examples/`, the `examples/` directory of the rest-api skill, for patterns of orchestration. That directory is not the canonical source of path names, so a path should be taken from the inventory rather than from an example.

| Need | Place to look |
|---|---|
| Endpoint methods and paths | `cobrowse-sdk-api.md` |
| Exact scopes for an operation | Zoom API Hub operation page |
| Orchestration patterns | The skill's `examples/` directory |